**`configs` entries that Amazon Bedrock rejects**

`configs` (`Configs` in C# and Go) holds the entries that name individual tools of the agent toolset, the agent's built-in tools. Claude Managed Agents on Amazon Bedrock (beta) returns a 400 error when an entry names web search or web fetch. The purpose of the entry makes no difference: one that only turns the tool off fails too. Neither web search nor web fetch is available on Amazon Bedrock, so leave both out of `configs`.